# Runbook: monthly reporting tasks for a Claude Console organization

This runbook is for an administrator who reports spend with the Usage and Cost Analytics API (beta) and a Console Admin API key.

## Task A: refresh the workspace name table

Cost and usage rows identify workspaces by ID, so a readable report needs a table that maps IDs to names. Build it from List Workspaces and pass `include_default=true`. Without that parameter the default workspace isn't in the response, and the table will have a gap.

The gap matters because the default workspace has a `wrkspc_` ID of its own, just as other workspaces do, and its rows show that ID in `workspace_id`. If a report contains an ID the table lacks, send it to Get Workspace. A response with `"name": "Default"` means it is the default workspace.

## Task B: isolate the default workspace's spend

Put the default workspace's `wrkspc_` ID in the `workspace_ids[]` filter. No special value is involved.

## Task C: list Claude Code cost by person

Filter the cost endpoint to the `claude_code` product and group by `actor`, the identity that made each request:

```bash
curl --globoff "https://api.anthropic.com/v1/organizations/analytics/cost?\
starting_at=2026-09-01T00:00:00Z&\
ending_at=2026-10-01T00:00:00Z&\
products[]=claude_code&\
group_by[]=actor" \
  -H "anthropic-version: 2026-10-21" \
  -H "anthropic-beta: analytics-usage-cost-2026-08-24" \
  -H "x-api-key: $ANTHROPIC_API_KEY"
```

When the request is about what people did in Claude Code as well as what it cost, a Claude Console organization can turn to the Claude Code Analytics API. It reports activity per user, and the cost figure it gives is an estimate.